Dmitri needs to refresh about two hundred internal plugins after a company rebrand. His plan is to fire off every upload at once, while a colleague's cleanup job deletes old items in the background.

He should pace the job. Create Plugin Version in the Claude Enterprise Plugins API (`POST /v1/organizations/plugins/{plugin_id}/versions`) is limited to 60 requests per minute per organization. The allowance is not reserved for version uploads: every Plugins API request that creates, changes, or deletes something counts against the same 60.

Since the limit applies to the whole organization, the colleague's Plugins API deletions and Dmitri's uploads draw on one shared budget. Two hundred uploads need more than three minutes even with nothing else running, so he spreads them out and agrees with the colleague on when each job runs.